An Android developer whose app runs Zoom Meeting SDK `6.3.1` in production opens a spreadsheet to track the releases he has missed. Which releases belong in it, and which columns does it need?

The Zoom plugin's SDK Upgrade Workflow, in the anthropics/knowledge-work-plugins repository, calls this record the release ledger. It collects all releases from `current_version` (exclusive) up to `target_version` (inclusive), so `6.3.1` itself stays out while the target goes in. If the target is `latest`, collection continues to the latest release. Each entry captures five things:

- Version
- Release date
- Release URL
- Breaking/deprecated notes
- Required migration actions

Upgrade steps are sorted in ascending version order. The releases come only from the RSS feed for his product and platform on Zoom's changelog, and the finished ledger leads into the next step, planning upgrade hops.